Vocabulary and the sourcing routine are the two barriers a default tiered social studies plan assumes, and recent student data mostly helps decide which deserves more weight. According to Anthropic's `k12-lesson-differentiation` skill, that data seldom changes the scaffold type entirely, so it refines a plan without being needed to produce one. For this reason Claude is told to generate the default plan first and then ask whether the teacher has exit ticket results, a prior sourcing task or a vocabulary check. Rule R8 calls this step the FA follow-up prompt, where FA stands for formative assessment.